**We're new to Day AI, and a teammate told me that Claude can both draft and send email through the Connector. Is that true?**

Your teammate is right. The Day AI Connector for Claude, as listed in the Claude marketplace, includes one tool named `create_email_draft` and a separate one named `send_email`, so drafting and sending each have their own tool. A third messaging tool, `send_notification`, covers notifications. Day AI is an AI-Native CRM, and these three tools are part of the Connector that gives Claude direct access to your customer data in Day AI.